A site reliability engineer's cache indicator reads "cold", and she can't tell whether caching has lapsed for now or was never reported. Two fields of the `prompt_cache` object, which Claude Code v2.1.251 or later sends to a status line script on stdin, separate the cases. `caching_observed` says whether any response this session reported cache tokens; `false` means prompt caching is off, or her provider or gateway doesn't report it. `warm` says whether the cached prefix is still within its TTL, the cache lifetime. It is also `false` when the last response reported no cache tokens, even while `caching_observed` is `true`.

```bash
input=$(cat)
echo "$input" | jq -r '.prompt_cache // empty |
  if .warm then "warm"
  elif .caching_observed then "not warm"
  else "no caching seen" end'
```